**Q: Will openshell-policy notify me if a proposal needs my decision or the collector dies?**

It won't, as the claude-quickstarts reference sends no alerts. A proposed network rule left for a person, a tripped breaker (the automatic stop of a session) and a dead audit collector each appear only as a line in a file or a terminal. The README advises watching the agentpolicy ledger for these entries:

```
"action": "escalate"
"kind": "stop"
"kind": "audit_gap"
```

It also recommends running the services under a supervisor that restarts them.